**I've got instructions for brand guidelines, weekly reports, and spreadsheet cleanup. My plan is to bundle it all into one big custom skill in Claude so there's less to manage. Good idea?**

Split them up instead. Anthropic's best practice for custom skills in Claude is to organize by purpose, which means a separate skill for each job and not one skill meant to do everything. In your case that's three skills: one for brand guidelines, one for weekly reports, and one for spreadsheet cleanup. Give each a clear, specific description, since the description tells Claude when to invoke that skill. Each skill also has its own switch in your skills list, so you can toggle them on or off individually.